A graduate student in computational biology writes analysis scripts with Claude Code and suspects that a handful of his requests consume far more than the rest. He would like to find out which ones, and to see how well caching has been working across his sessions.

Both questions fall within what the Session Report plugin covers. Session Report, a plugin in the Claude marketplace, produces an explorable HTML report of Claude Code session usage across five areas: tokens, cache efficiency, subagents, skills, and the most expensive prompts. The student would turn to the most expensive prompts to identify his heaviest requests and to cache efficiency for his second question. The same report also covers his token usage, along with the subagents and skills involved in his Claude Code sessions.